The domain allowlist of a Zoom App must contain the exact domains that the app uses, for development and for production. Step 2 of the Zoom Apps SDK 5-Minute Preflight Runbook, a file in the partner-built Zoom plugin in the anthropics/knowledge-work-plugins repository, is devoted to confirming it. According to that runbook, the allowlist is the first thing to check if the app panel is blank or refuses to load.